**Q: What validation does inventory-planner run before calculating?**

A: The inventory-planner skill in Anthropic's Small Business plugin runs five data quality checks before any math and reports what they find:

1. It looks for negative stock, which means the count is wrong and gets flagged.
2. It finds items with sales but no stock record, or stock but no sales record.
3. It finds duplicate SKUs that carry different names.
4. It says so when the history window is shorter than 28 days, because the 28-day velocity (rate of sale) will not be reliable.
5. It looks for zero-sales stretches that coincide with zero stock.

In the skill's worked example, two negative counts were flagged, both compressors, and both were recounted.